"Data plane" is the name for the share of Claude Managed Agents work that application code owns: starting sessions with an agent ID that was stored earlier. In a Go service, this is where `client.Beta.Sessions.New` from the Anthropic Go SDK appears. Its counterpart is the control plane, which covers creating and updating agents and environments. The recommended arrangement gives the control plane to the Anthropic CLI, which syncs version-controlled definition files with `ant apply`.